Posting an SMS message in Zoom Phone and fetching one by its message ID share an OAuth read scope, according to the granular scopes reference in the Zoom plugin for Claude. The two endpoints differ in one respect: "Get SMS by message ID" has a `:master` form, while "Post SMS message" lists none. Both list the first two strings below, and only the get endpoint lists the third:

```
phone:read:sms_message
phone:read:sms_message:admin
phone:read:sms_message:master
```